The Docker Compose stack for self-hosted Claude Managed Agents starts the worker for each session in a container of its own, and the `cma-sandboxes` Helm chart gives each session's worker its own pod in the same way. A worker is the program that runs an agent's shell and file tools. It doesn't isolate the agent's `bash` shell, so any isolation comes from whatever the worker is running in.